A patent attorney has ten minutes between meetings and a new disclosure to assess. She wants the answer first, the reasons second, and a clear view of what is still unknown.

The invention screen memo written by the invention-intake skill, from the ip-legal plugin in Anthropic's claude-for-legal repository, follows that order. It opens with a bottom line of PURSUE, INVESTIGATE or DECLINE and one sentence giving the reason in plain language. A table then covers six screens: novelty signals, obviousness flags, § 101 eligibility, public disclosure / bar dates, detectability, and strategic value. Each row carries a ✓, 🟡 or 🔴 verdict and one-line reasoning, with dates added on the disclosure row. The memo closes with open questions, meaning things that would change the answer before the screen converts to a filing decision, and a decision tree of next steps.